Grace wants Claude Code to publish a chart as a claude.ai link again. She added `"enableArtifact": true` to her settings, started a new session, and nothing changed. Her team launches Claude Code through a wrapper script she has never read.

The links are Claude Code artifacts, live web pages published from a session. Three ways of switching them off can't be overridden by a settings file. Once artifacts are turned off in a file passed with `--settings`, with the `CLAUDE_CODE_DISABLE_ARTIFACT` environment variable, or by an administrator in managed settings, no settings file turns them back on.

Grace should look for the place where they were disabled. She can read the wrapper for a `--settings` file containing `"enableArtifact": false` or for `CLAUDE_CODE_DISABLE_ARTIFACT=1`. If neither appears, she can ask her administrator about managed settings.